Native iOS work with Zoom Contact Center can involve chat, video, ZVA or scheduled callback integrations, and also bridging the app lifecycle, supporting the rejoin flow and handling callbacks. These topics of the Zoom Contact Center SDK for iOS are gathered in one skill of the partner-built Zoom plugin for Claude. Its file is `partner-built/zoom-plugin/skills/contact-center/ios/SKILL.md` in the GitHub repository `anthropics/knowledge-work-plugins`, which belongs to Anthropic, and the skill is named `contact-center/ios`.